**Permissions on a Claude Office add-in export folder**

A Claude Office add-in export folder should be treated as a secret. The export scripts in Anthropic's `claude-for-msft-365-install` plugin set no permissions of their own, so the copy is only as private as the folder it is written to. By default, a folder created directly under `C:\` is readable by every user of that PC, and a new folder directly in a macOS home folder by every local account on that Mac. The macOS example runs under `umask 077` for that reason. A folder that already exists keeps the permissions it has.

```bash
(umask 077; ./scripts/export-addin-data.sh --out ~/claude-export)
```